**Q: I keep hesitating between opening a Claude chat and starting something in Claude Cowork. Is there a quick way to decide?**

A: Ask whether you want a short exchange or a deliverable. That is the rule of thumb from Austin Lau, growth marketing lead at Anthropic, who called this choice the spot where most people get stuck. Use chat when what you want fits in a few exchanges, such as a question, an explanation, a brainstorm or a gut check. Use Claude Cowork when you need a deliverable: a file someone will open, a deck someone will present, or a spreadsheet to be sorted. Lau also recommends Claude Cowork for anything multi-step, anything touching more than one file, file type or app, and anything you'd describe as a task rather than a question.